**Q: When I brainstorm through XMemo's plugin for Claude, does it take account of approaches that already failed, or only my goals?**

It takes failed approaches into account too. The `brainstorm` skill in the XMemo plugin, a shared-memory plugin in the Claude marketplace, runs a structured brainstorm grounded in XMemo. As the listing describes it, the skill recalls prior goals, constraints, decisions, and failed approaches. It then generates distinct options, tests them, and converges on a direction. That final direction is user-approved, so the brainstorm ends on a choice that you have agreed to.